A hiring wave can mean sending hundreds of Claude Enterprise invitations while the same job also lists members and reads groups. Those two kinds of traffic draw on different allowances. Listing members, reading groups and the other Admin API calls spend one shared allowance of 100 requests a minute for the organization. The invitations spend a separate hourly allowance of 1,200, which belongs to invite creation alone. Whichever one runs out, the status code is the same: 429 Too Many Requests.